**Q: Every row I get back from the per-user cost report has `starting_at: null`. Is something broken?**

Nothing is broken. In the legacy Claude Enterprise Get Per-User Cost endpoint (`GET /v1/organizations/analytics/user_cost_report`), the row-level `starting_at` field marks where that row's UTC time bucket begins. It is an RFC 3339 timestamp and is inclusive. Rows only have time buckets when you send the `bucket_width` query parameter (`1d`, `1h` or `1m`), so without that parameter the field stays null.

To fill it in, add something like `bucket_width=1d`. The `ending_at` query parameter becomes required once `bucket_width` is set, and one user can then span several rows, one for each bucket with usage.